Denis Shiryaev, Group Product Manager at JetBrains, commented on the company's Claude Agent integration in Anthropic's customer case study. "Claude Code has earned broad recognition among professional developers," he said. He added that developers can now use Claude's agentic capabilities, "the same ones that make Claude Code so effective," to accomplish high-value tasks directly inside JetBrains.